**Q: My understanding is that the memory store always wins conflicts in self-hosted Managed Agents, so deleting a stale memory from the store mid-session is final. Correct?**

There is one exception, and it is this case. In a Claude Managed Agents (beta) self-hosted sandbox with a store attached as `access: "read_write"`, suppose a memory is deleted in the store while the agent has changed its file in the sandbox since the previous sync. At the next sync, the worker creates the memory again from that local file, undoing your deletion.

The store does win the other two conflicts. When the store's copy changed, its version replaces a locally edited file or restores a locally deleted one.